A document-processing router sends each job to one of several Claude models through the Messages API on the Claude API. Its maintainer wants to know which branches need code for replies that a safety check cuts off or leaves empty.

Such replies are classifier refusals: HTTP 200 responses with `stop_reason` set to `refusal`. In the Messages API on the Claude API they have the status Available, and are always on, for twelve models:

- Claude Fable 5.2, Claude Fable 5.1 and Claude Fable 5
- Claude Mythos 5.2, Claude Mythos 5.1 and Claude Mythos 5
- Claude Opus 5.6, Claude Opus 5.5 and Claude Opus 5
- Claude Sonnet 5.6 and Claude Sonnet 5.5
- Claude Haiku 5.5

Every branch that targets one of these models needs the `stop_reason` check. The list is specific to the Claude API, and other platforms such as Amazon Bedrock have their own lists.